**The account menu as an organization check after a data copy**

The account menu sits at the bottom of the sidebar in Claude Desktop on third-party (3P) and shows the organization name. On devices configured through the Enterprise Admin Console, that name is a troubleshooting check after an administrator copies a user's data to a new device. The new device should show the same organization as the old one. If it shows another name while chats, tasks, Code sessions, or projects are missing, the mismatch needs to be fixed.